**A changed `max_list_cost` must exceed consumed list cost**

`max_list_cost` is the cap in a Claude Managed Agents (beta) session budget, and an update may move it up or down. The new value has one floor: it must be strictly greater than the list cost the session has consumed, meaning its usage priced at public list rates. A value equal to or below that cost returns status 400 with this message:

```
budget.max_list_cost must be greater than the session's consumed list cost
```

Choose the new cap from the session's `usage.list_cost`, a cent or more above it, since the reported figure is rounded.